Two colleagues at a travel-itinerary startup argue over a failed request. One insists that the name of the preview feature is misspelled; the other is sure their organization simply has not been given access. Both point to the same HTTP 400 `invalid_request_error` from the Claude API:

```text
Unexpected value(s) `<value>` for the `anthropic-beta` header.
```

The message cannot settle the argument. The `anthropic-beta` request header carries beta values, and the API returns this identical text in two cases: when the value does not exist, and when it exists but is not enabled for the organization. A beta that the organization lacks therefore appears as a 400, not as a 403 `permission_error`. Both possibilities need checking separately: that the value is written exactly right, and that it is enabled for their organization. Retrying does not help, because a 400 is not retryable.